**Keeping Claude apps gateway developers on chosen model versions**

From Claude Code v2.1.352, developers signed in to a Claude apps gateway default to the newest Opus the gateway offers. An organization that wants them to stay on Opus 4.7 and Sonnet 4.6, or that uses custom model IDs, can override this through managed settings:

```json
{"env": {"ANTHROPIC_DEFAULT_OPUS_MODEL": "claude-opus-4-7", "ANTHROPIC_DEFAULT_SONNET_MODEL": "claude-sonnet-4-6"}}
```

The Opus version comes from `ANTHROPIC_DEFAULT_OPUS_MODEL`, and the Sonnet version comes from `ANTHROPIC_DEFAULT_SONNET_MODEL`. Both variables sit in the `env` object.